An agricultural co-op's developer has decided to write her own code for operating the browser that Claude will use on grain-elevator bid pages. Before designing it, she wants to read something that already runs.

Anthropic's claude-quickstarts repository has an example browser driver in its `browser-toolset` directory, at https://github.com/anthropics/claude-quickstarts/tree/main/browser-toolset. A driver is the component you supply to the SDK's browser toolset to operate the browser. The example comes in both Python and TypeScript, the two SDKs where the browser toolset is available in beta. It controls Chromium through the Chrome DevTools Protocol (CDP).

The example isn't production code, so she should study it as a reference and not deploy it as the co-op's finished driver. Writing a driver is the advanced route in any case, and a provider's driver is the recommended starting point when one fits.